**My shell profile always sets `ANTHROPIC_API_KEY`. If I add my admin token next to it, the token takes priority for encryption key setup, correct?**

It's the reverse. With both `ANTHROPIC_AUTH_TOKEN` and `ANTHROPIC_API_KEY` set, the SDK and the `ant` CLI send the API key rather than the token.

The Admin API calls for a customer-managed encryption key (CMEK) on Claude Platform need an access token with the `org:admin` scope. Set `ANTHROPIC_AUTH_TOKEN` to that token and unset `ANTHROPIC_API_KEY` before running them. In the Python SDK, you then construct the client with no arguments:

```python
client = anthropic.Anthropic()
```